The code execution and Skills switches in Organization settings determine whether members of a Claude Enterprise organization can see Skills. An Owner has to turn on both for the organization, and members see no Skills until both are on. To find the two switches, the Owner opens Organization settings, searches for "Skills", and clicks the first result. This step is a prerequisite for using Skills on Enterprise plans, including the Claude for Financial Services Skills, which are in research preview.